A campground-reservation assistant on Claude Sonnet 5.5 runs a background timer that refreshes the stored chat while campers check maps. Its developer treats a failed refresh as harmless and never logs one. A missed keep-alive request lets the 5-minute prompt cache expire, and the next turn writes the conversation again. Anthropic saw this on Claude Sonnet 5.5 in its September 24, 2026 triage measurement with a 6-minute pause before every turn. In one run, 2 of 39 keep-alive requests timed out, and the cache expired before those two turns. That session wrote 214,000 tokens to the cache, against 80,000 to 85,000 in the other two runs, and cost 38% more than the same run's 1-hour session. Anthropic's 6-minute keep-alive figures exclude that run, so they do not include the cost of timeouts.